A product brief for a dental-supply wholesaler's admin portal lists two screens. One lets IT publish Claude add-ons and decide who gets them. The other shows a chart of how often staff use each one. The developer assumed that a single backend integration would feed both.

On Claude Enterprise these are two different APIs. The first screen belongs to the Plugins API, which handles management. It inventories the organization's plugins, publishes plugins and new versions, chooses the version members are served, controls who can use each plugin, downloads plugin files for review, and checks a Git marketplace before it is connected. It requires an Enterprise Admin API key and is limited to Claude Enterprise organizations.

The chart belongs to the Analytics APIs. They report plugin usage: which plugins and skills members use, and how often. The developer plans a separate integration for that screen.